Several clients of a freelance translator have not paid, and he has lost track of who is late and by how much. Writing a polite nudge to each of them is the chore he keeps postponing.

Money that customers still owe is called receivables, and the Zoho Books plugin for Claude has a feature named "Track receivables". According to its Claude marketplace listing, a user with Zoho Books connected to Claude can see unpaid and overdue invoices and outstanding balances, and can get a payment reminder drafted for each customer. The translator would ask in the chat which invoices are unpaid or overdue and what balance each client has outstanding, and then ask for the reminders. The listing describes those reminders as drafted, one for each customer.